The `single_loop/` folder in the support-desk example of Anthropic's single-agent-loop-kit GitHub repository holds one end state of the example's support agent. That agent belongs to Tamberwick Home, a made-up appliance retailer. After the whole migration plan has been carried out, the agent consists of one loop, one skill, eight tools, one subagent called as a tool, and one handoff. It replaces the starting system in `app/`, where a router sits in front of six specialist subagents.